**My memory handler already blocks path traversal. Anything else before I ship it?**

Yes, add size limits. Blocking traversal attempts like `../../etc/passwd` keeps operations inside the memory directory, but it does nothing about how much gets written there. A production backend for the Claude API's `memory_20250818` tool should also cap the size of individual files and the total size of the memory directory. Because the tool is client-side, your application performs the writes, so these caps belong in your own handler. If you started from the Claude Cookbook's Python `MemoryToolHandler`, note that it includes the traversal guard but no size caps, so you need to add them.